**Orders are sent. What does Anthropic's restock skill suggest next, and will it keep pushing things I've already said no to?**

The restock skill in Anthropic's Small Business plugin names "pay the bills" (`/pay-the-bills`) as the natural next step once the vendor bills arrive. It lists two nearby options as well: "cash forecast" (`cash-flow-snapshot`), which shows what the committed orders do to the next 60 days, and "close the month" (`/close-month`), for when the period ends.

As for repeated suggestions, the skill tells Claude to offer at most three next steps and to skip any offer the owner already declined in that session.